**Controlling, authenticating, and recording what an agent sends out**

A team taking a self-hosted agent to production has three things to arrange for outgoing requests: limiting them to an approved list of domains, attaching credentials to them, and keeping a log of them. A single component can cover all three when it sits on the outbound path from the container. For the Claude Agent SDK, the recommended production setup is to send outbound traffic through an egress proxy that performs this allowlisting, credential injection, and request logging.